**Fields in the Retrieve a Message Batch example response**

The Retrieve a Message Batch endpoint of the Claude API has an example 200 response with ten top-level fields: `id`, `archived_at`, `cancel_initiated_at`, `created_at`, `ended_at`, `expires_at`, `processing_status`, `request_counts`, `results_url` and `type`. In it, `processing_status` is `"in_progress"` and `type` is `"message_batch"`.

```json
{
  "id": "msgbatch_013Zva2CMHLNnXjNJJKqJ2EF",
  "archived_at": "2024-08-20T18:37:24.100435Z",
  "cancel_initiated_at": "2024-08-20T18:37:24.100435Z",
  "created_at": "2024-08-20T18:37:24.100435Z",
  "ended_at": "2024-08-20T18:37:24.100435Z",
  "expires_at": "2024-08-20T18:37:24.100435Z",
  "processing_status": "in_progress",
  "request_counts": {
    "canceled": 10,
    "errored": 30,
    "expired": 10,
    "processing": 100,
    "succeeded": 50
  },
  "results_url": "https://api.anthropic.com/v1/messages/batches/msgbatch_013Zva2CMHLNnXjNJJKqJ2EF/results",
  "type": "message_batch"
}
```